A developer runs a video transcoding service with an assistant built on the Claude Messages API. After a nightly server restart, users reopen old chats and Claude asks to wait for a transcode that no process is running anymore.

The service uses async tools: it answers a slow tool call right away with a `tool_result` block whose `status` is `"running"`, and it sends a second `tool_result` for the same call later. The API never requires such a call to end, and it reads a call's state only from the conversation. When the application stops work, for example because the user cancels or the process shuts down, the stored messages don't change. If the conversation is sent again later, the call's latest result still says `running`, and Claude might wait for a result that never arrives. Unless the service can still deliver the real outcome, it should end the call with a `failed` result.